# Code review: a Python helper for identity provider status

This function consumes the Compliance API response from GET `/v1/compliance/organizations/{organization_id}/settings`. Here `settings` maps each setting's `name` to its `value`.

```python
def sign_in_report(settings):
    idps = settings.get("identity_providers", [])
    for idp in idps:
        usable = idp["shown_at_sign_in"]
        if idp["sso_restricted_to_scim_directory_members"]:
            print(idp["id"], "only SCIM-active people can sign in")
    for d in settings.get("verified_domains", []):
        print(d["domain"], d["idp_connection_ids"][0])
```

**Comment 1: the empty-list fallback hides a key problem.** `identity_providers` lists the parent organization's identity provider (IdP) connections, oldest first, and is the same for every organization under that parent. API keys restricted to a single organization never receive it, so a missing setting should be reported as unavailable, not as zero connections.

**Comment 2: `shown_at_sign_in` is not usability.** It records whether the sign-in page lists the connection while its single sign-on is enabled. With a false value, people can still sign in by beginning at the identity provider. Use `sso_enabled`, since a connection can be used only while its single sign-on is enabled. The report could also print the remaining field, `directory_sync_enabled`.

**Comment 3: the printed message overstates the restriction.** `sso_restricted_to_scim_directory_members` limits sign-in through that connection to people its SCIM directory lists as active, but primary owners and parent organization owners are exempt.

**Comment 4: `[0]` can raise an error.** `idp_connection_ids` is empty for a domain that routes single sign-on to no connection. When it has several IDs, the first is the earliest one added to the domain. Loop over all of them and look each up by `id` in `identity_providers`.